Getting the most recent version of an agent into a new Managed Agents (beta) session takes only its ID, passed to session create as a plain string. That shorthand resolves to the latest version, so it is the wrong tool for rerunning an earlier configuration. For a fixed version, send an object whose `type` is `"agent"` and which holds both `id` and `version`; this object is the pinned reference.

```typescript
// client.beta.sessions.create fields
agent: "agent_abc123"
agent: { type: "agent", id: "agent_abc123", version: 3 }
```